**Q: New to this. Why would parsing OpenShell's log lines be a security concern? They come from OpenShell itself.**

Only part of each line does. NVIDIA OpenShell's shorthand text for OCSF audit events interleaves the supervisor's verdict with text that the sandboxed program chooses: the binary path, the host and the request path. A line looks like this:

```
NET:OPEN [INFO] ALLOWED /usr/bin/curl(0) -> example.com:443 [policy:r engine:opa]
```

Any consumer that turns such lines into evidence therefore has to defend against injected text. The openshell-policy reference in anthropics/claude-quickstarts does so in its parser, `src/agentpolicy/shorthand.py`. Its ISSUES.md, written against OpenShell 0.1.2, notes that structured fields, ideally the event's full OCSF JSON, would remove the need.